Priya has built a small add-on for Claude Code at her logistics company and, before handing it to colleagues, wants a checklist for judging whether its files are laid out sensibly. She finds one in the plugin-dev plugin, published in the GitHub repository anthropics/claude-plugins-official. Its plugin-structure skill includes a reference file, `component-patterns.md`, on arranging plugin components such as commands, agents, skills and hooks.

That file closes with best practices sorted into five areas: naming, organization, scalability, maintainability and performance. Each area holds three recommendations. Priya can go through them one by one, asking whether file names say what they do, whether related pieces sit together, whether the layout can grow, whether it stays consistent, and whether it keeps discovery and loading fast.